**The transitional ZDR arrangement can change**

The transitional zero data retention (ZDR) arrangement for Claude Fable 5.2, Claude Fable 5.1, and Claude Fable 5 is subject to change by Anthropic. Anthropic may modify the arrangement or withdraw it, including in response to misuse. The arrangement lets eligible customers use ZDR with these three models for their own internal business applications. It is offered for a limited time and is intended as a transition to Enterprise Frontier Safeguards (EFS).